**What's `clear_tool_inputs` for, and what happens if I omit it?**

It is an option of `clear_tool_uses_20250919`, the tool result clearing strategy in the Claude API's context editing beta (header `context-management-2025-06-27`). Omit it and you get the default: the API clears tool results only, and the tool calls stay in context. Set it to `true` and the API clears both the tool results and the tool calls, meaning the tool use parameters. Take a search tool as an example. By default, the old search results are removed while the call carrying the query remains; with `clear_tool_inputs` set to `true`, the call is cleared too.